**Does Claude in Excel only see what's in my workbook, or can it bring in outside data? And do I have to trigger Skills by hand every time?**

It can reach beyond the workbook. Claude for Excel, the Excel add-in for Pro, Max, Team, and Enterprise plans, supports connectors, which pull external context into your workbook. S&P Global, LSEG, and Daloopa are examples of the connectors it can use.

Skills, which are reusable task recipes, don't need a manual trigger each time. Once a Skill is enabled, Claude for Excel applies it automatically while you work. The automatic behavior covers the Skills you have enabled.